# `/remote-control` or `/remote-env`? Questions about two similarly named Claude Code commands

**Do the two commands do the same thing?**
No. `/remote-control` concerns the session you are in right now and makes it available for Remote Control from claude.ai. `/remote-env` concerns cloud sessions, and it picks the default cloud environment for the ones you start from the CLI.

**Which one fits if I want to reach my running session from claude.ai?**
Use `/remote-control`. The alias `/rc` does the same thing with less typing.

**What does Remote Control require?**
It needs a claude.ai subscription. When you run `/remote-control` while signed out, Claude Code prints a message saying so and tells you how to sign in.

**Which one fits if my cloud sessions should start in a particular environment?**
Use `/remote-env` and choose that environment as the default. The choice covers cloud sessions launched from the CLI.

**How do I get my bearings after stepping away from a session?**
Claude Code has an automatic session recap that appears after you have been away. To get a summary at a moment of your own choosing, run `/recap`, which generates a one-line summary of the current session on demand.

| Need | Command |
|---|---|
| Offer this session to Remote Control on claude.ai | `/remote-control` or `/rc` |
| Set the default environment for CLI-started cloud sessions | `/remote-env` |
| Summarize this session in one line now | `/recap` |